`QtVideoRenderer` is the example class that the partner-built Zoom plugin (in anthropics/knowledge-work-plugins) uses to show Zoom Video SDK for Linux frames in a Qt interface. It inherits both `QWidget` and `IZoomVideoSDKRawDataPipeDelegate`, the interface that receives raw frames. In `onRawDataFrameReceived` it converts the YUV frame to a `QImage` and emits `frameReceived`, a step the guide labels thread-safe. A slot attached with `connect` then draws the image on the main thread.

```cpp
class QtVideoRenderer : public QWidget, public IZoomVideoSDKRawDataPipeDelegate {
    Q_OBJECT
signals:
    void frameReceived(QImage frame);
    
public:
    void onRawDataFrameReceived(YUVRawDataI420* data) override {
        QImage img = ConvertYUVToRGB(data);
        emit frameReceived(img);
    }
};
```